The evening before a deposition, a litigation associate is outlining questions in Claude and needs to check what the documents in one case say about a disputed delivery date. He would prefer to ask right where he is working and avoid switching to another screen.

The LOIS connector for Claude covers this. LOIS is Filevine's legal AI assistant, and the connector lets a user ask about the documents in one Filevine matter from inside Claude. The answer is drawn from those documents, and the LOIS console does not have to be opened.

One condition applies: a Filevine account with the LOIS product is required. With that in place, the associate adds the connector from claude.com/marketplace/plugins/lois and asks his question about the matter's documents in Claude.